**Python `resources` list for a frontend and a backend repository**

This `resources` list mounts two GitHub repositories in one Claude Managed Agents (beta) session. The first entry clones `org/frontend` into `/workspace/frontend`, and the second clones `org/backend` into `/workspace/backend`. Pass the list as the `resources` argument of `client.beta.sessions.create` in the Python SDK.

```python
resources = [
    {
        "type": "github_repository",
        "url": "https://github.com/org/frontend",
        "mount_path": "/workspace/frontend",
        "authorization_token": "ghp_your_github_token",
    },
    {
        "type": "github_repository",
        "url": "https://github.com/org/backend",
        "mount_path": "/workspace/backend",
        "authorization_token": "ghp_your_github_token",
    },
]
```